**Q: How do I select one particular tool in the Claude API request itself, rather than only naming it in the prompt?**

Pass the `tool_choice` parameter with the type `tool` and the tool's name. The unknown-keys example in the Claude Cookbook's recipe on extracting structured JSON with tool use (April 3, 2024) does this in the Anthropic Python SDK:

```python
response = client.messages.create(
    model=MODEL_NAME,
    max_tokens=4096,
    tools=tools,
    tool_choice={"type": "tool", "name": "print_all_characteristics"},
    messages=[{"role": "user", "content": query}],
)
```

`MODEL_NAME` is `"claude-haiku-5-5"`, `client` is an `Anthropic()` instance, and `query` is the user prompt. The `tools` list is still sent alongside `tool_choice`; it holds the definition of `print_all_characteristics`, a tool with an open-ended schema for a character's traits.